**`usage.iterations`**

In responses from Claude's beta Messages API (`POST /v1/messages`), `usage.iterations` is a per-iteration breakdown of token usage, and it can be null. Each entry stands for one sampling iteration and has its own input and output token counts and cache statistics. The `type` field tells the entries apart and takes one of four values: `message` for a sampling iteration, `compaction` for a compaction iteration, `advisor_message` for an advisor sub-inference iteration, and `fallback_message` for the fallback-model attempt that served the response.